**What comes back after removing a workspace from a federation rule in the Claude API**

After a workspace is removed from a workload identity federation rule, the Claude API reply identifies both sides of the request with strings. The rule's tagged ID arrives in `federation_rule_id`, while the tagged ID of the workspace that the delete request named arrives in `workspace_id`. A third field, `type`, defaults to `"federation_rule_workspace_deleted"`.

```
type: "federation_rule_workspace_deleted"
federation_rule_id: string
workspace_id: string
```

The Remove Federation Rule Workspace endpoint returns these fields as a `WorkspaceRemoveResponse` object.